The Usage and Cost Analytics API is Anthropic's API for token usage and cost data. It serves Claude Console organizations and Claude Enterprise organizations alike. Its purpose differs from that of the two product analytics APIs, the Claude Code Analytics API and the Claude Enterprise Analytics API, which report productivity metrics and engagement or adoption respectively.